**Q: I asked Claude Science to install a Python package whose new version hit PyPI three days ago, and I got the previous version. Is something cached?**

The likely cause is a deliberate waiting period. Some Python installs in Claude Science (beta) pass over any PyPI release that is under seven days old, as a precaution in case someone hijacked that release. The result is either that you receive an earlier version of the package, as you did, or that the install fails. Your release is three days old, so it falls inside that window. If you trust the new release and need it now, ask Claude to install that exact version without waiting.